Before adding anything to his staff's tools, the office manager of an architecture firm wants to know whether people will have to create another account or remember one more password. His team already signs in to Webex for client calls. He is looking at Webex for Claude, the Claude marketplace listing for the Webex Suite MCP, which brings Webex meetings, messages and Vidcast videos into Claude. The listing answers his question in one sentence: "All of this works securely through your existing Webex account, no new logins, no extra setup required." By that claim, each architect uses the Webex account they already have, and no separate credentials or additional configuration stand between them and their meetings, messages and videos in Claude.